**Where do I find the arguments Claude passed to a tool?**

*New to Inference hooks, and I want my server to inspect what a tool gets called with.*

Read the `input` field of the `tool_use` block. In Inference hooks (for Claude Enterprise organizations only), that block has `id`, the identifier the matching tool result references; `tool_name`, the tool's name; and `input`, the arguments the model passed. A fourth field, `tool_info`, is an object that says who runs or provides the tool. It appears only on a tool call frame, the request sent before tool calls run when **Validate tool calls** is on. On other frames it is left out, and it is never `null`.